A hotel group runs two agents on Claude Opus 5.6. The review-analysis agent allows 128,000 output tokens per request and targets 64,000 for the job. The rate-audit agent allows 16,000 per request and targets 200,000 for the job. A new hire assumes that one of these setups must be backward.

Both are valid. The per-request number is `max_tokens`, a hard cap on each individual request. The per-job number is a task budget, `output_config.task_budget`, an advisory allowance for a full agentic loop that may span many requests. Task budgets are in beta on the Messages API and need a supported model and the `task-budgets-2026-03-13` header.

Because the scopes differ, the values are independent, and neither has to be at or below the other. The review agent pairs `max_tokens=128000` with `"total": 64000`, and the audit agent pairs `max_tokens=16000` with `"total": 200000`.